Once an AI tool returns its work, responsibility for that work rests with you. You check it against your own knowledge, you are open with people such as your customers about AI's part in it, and you stand behind what you finally use. Claude Academy's AI Fluency for Small Businesses course calls this validating step Diligence. It completes the Delegation-Diligence loop, which opens with the decision about what to hand off.